For raw data, a Zoom Meeting SDK app on Linux supplies the app privilege token in a field named `app_privilege_token`. A Zoom Access Key (ZAK) goes into `userZAK`, and an on behalf token into `onBehalfToken`. All three have the type `const zchar_t*`. In the partner-built Zoom plugin's Linux reference, kept in the `anthropics/knowledge-work-plugins` repository, these token fields are members of the struct `JoinParam4WithoutLogin`.